Credentials, regulated data, and PII (personally identifiable information) in Claude chats and uploaded files can be flagged through content-level exposure analysis. Workforce AI Security from Check Point does this via the Claude Compliance API, and it also breaks Claude usage down by user and by surface. Its audit-grade view reaches organization-level MCP (Model Context Protocol) servers as well. Conversation content comes through the API for Claude Enterprise, but not for Claude Platform.